An open Safety Case can approach its deadline of 7 calendar days without any automatic reminder from Anthropic. That happens when no file for the case exists in your Case bucket, the storage in your own cloud account to which Anthropic can write Safety Case files. A team using the beta Safety Cases API (Compliance API) should therefore list Safety Cases regularly to learn which are open, and shouldn't wait for a Safety Notice, Anthropic's message about a case, to prompt it.